The AI Fluency for Students course on Claude Academy teaches enduring principles for working with AI. Its focus is not on temporary tips, on prompts or on particular tools. The principles are meant to support a student's judgment, helping them make thoughtful decisions on two questions: when to use AI, and how to use it.